**Capabilities of the Spring AI MCP client**

The Spring AI MCP client, used in Java applications that speak the Model Context Protocol (MCP), supports more than the single-server setup of the Brave Search chatbot. It allows multiple clients with multiple transport types, namely `STDIO` and Streamable HTTP. It integrates with Spring AI's tool execution framework. Client initialization and lifecycle management are handled automatically.